**I'm new to the anthropics/commerce-agents repo and a bit nervous about the shopping agent. If the model calls `checkout`, that takes the customer's payment, right?**

No. The built-in `checkout` tool in the anthropics/commerce-agents shopping agent is a presentation component, meaning a tool whose job is to put something on the user's screen. When the model calls it, the component renders the cart, and it charges nothing. It is listed in `shopping_agent/enrichment.py` alongside the other display components, such as `present_products` and `present_order_status`. The name suggests a transaction, but a call to `checkout` shows the customer the cart's contents without any charge being made.